**I'm new to the clinic, and I expected the client-letter skill to hand me a finished letter in its default mode. Why would it ask me to write the sections myself?**

That is how the default `guide` posture is designed. In the legal-clinic plugin of anthropics/claude-for-legal, the `client-letter` skill follows a `pedagogy_posture` setting from the supervisor's guide, and `guide` applies unless another value is set. Under it, the skill tells Claude to supply the letter's structure and a checklist covering required elements, plain-language targets and the sign-off under the student practice rule. You then draft each section, and the skill has Claude comment on your register, reading level, required elements and whatever you missed. Claude is told to offer to fill in a section only after you have tried it once.